# Which Run Deployment Now request fits your platform?

The beta Run Deployment Now endpoint starts a deployment right away. Anthropic gives an example request for each of three platforms. All three are POSTs whose path ends in `/v1/deployments/$DEPLOYMENT_ID/run`, and all three send `anthropic-version: 2026-10-21` and `anthropic-beta: managed-agents-2026-04-01`. They differ in host, credentials and how a workspace is named.

**If you call the Claude API directly,** post to `https://api.anthropic.com/v1/deployments/$DEPLOYMENT_ID/run`. Authenticate with `Authorization: Bearer $ANTHROPIC_API_KEY` and mark the empty body with `Content-Length: 0`.

**If you use Claude Platform on AWS,** post to `https://aws-external-anthropic.$AWS_REGION.api.aws/v1/deployments/$DEPLOYMENT_ID/run`. Have curl sign the request with `--aws-sigv4 "aws:amz:$AWS_REGION:aws-external-anthropic"` and `--user "$AWS_ACCESS_KEY_ID:$AWS_SECRET_ACCESS_KEY"`. Add `x-amz-security-token: $AWS_SESSION_TOKEN` and `anthropic-workspace-id: $ANTHROPIC_AWS_WORKSPACE_ID`.

**If you use Google Cloud (Anthropic managed),** post to `https://claude.googleapis.com/v1/projects/$ANTHROPIC_GOOGLE_CLOUD_PROJECT/locations/global/workspaces/$ANTHROPIC_GOOGLE_CLOUD_WORKSPACE_ID/invoke/v1/deployments/$DEPLOYMENT_ID/run`. The bearer token comes from `gcloud auth application-default print-access-token`, and the request sends `Content-Length: 0`.

| Platform | Credential in the example | Workspace in the example |
|---|---|---|
| Claude API | API key as bearer token | Not given |
| Claude Platform on AWS | SigV4 signature plus session token | `anthropic-workspace-id` header |
| Google Cloud (Anthropic managed) | `gcloud` access token as bearer token | Segment of the URL path |

At the level of the endpoint's definition, three headers are listed, each optional: `anthropic-version` is a string, `anthropic-beta` is an array of `AnthropicBeta` values, and `anthropic-workspace-id` is a string. Of the three example requests, only the AWS one sends `anthropic-workspace-id`.